**The naive rolling buffer and the prompt cache**

The naive rolling buffer removes screenshots from a computer use conversation one at a time as they age out. Each removal changes the request prefix, so the prompt cache is invalidated on every turn. Anthropic's May 13, 2026 article on computer and browser use with Claude says this is how rolling buffers got their reputation for breaking caching. Its fix is to prune in batches: the prefix stays byte-identical for several turns, invalidates once, and then holds stable again.